Rafael followed a tutorial whose screenshots showed sample servers in the MCP Inspector, a tool for Model Context Protocol servers. He had first launched the terminal interface with `mcp-inspector --tui` and found an empty list. Opening the web client afterwards still showed no samples.

Both results follow from the seeding rules for the catalog, the Inspector's writable server list. The CLI and TUI seed a new catalog with no entries, because they are non-interactive or list-driven and samples would be noise:

```json
{ "mcpServers": {} }
```

Seeding happens only when the file does not exist yet, in every client. The TUI had already created Rafael's catalog, so the web backend left it alone. To get the samples, he can point the web client's `--catalog` at a path where no file exists. A read-only `--config` file is never seeded.